**`Name` and `Description` in the C# and Go SDKs**

`Name` and `Description` are the C# and Go spellings of `name` and `description`, which label a workflow run and its phases (named stages) in Claude Managed Agents (beta). Those SDKs also capitalize `Phases`, `ID` and `Result`. A workflow run executes a multi-agent program the agent wrote, and its labels are text the model wrote, so they can repeat words from your request. The run's name has a second possible origin: the server can assign it.